**Chat and session tags inherit three rule sets**

Chat and session tags, selected with `claude_apps` in the beta Usage and Cost Analytics API on Claude Platform (header `analytics-usage-cost-2026-08-24`), follow the project tag rules for request logs, for keys and values, and for parent organization keys. Values are case-sensitive and keys aren't, for example, and a parent organization's key gets a `400` error on tag grouping or filtering. A filter's value can be logged because it is in the URL. Grouping by the tag within the grouping limits and using that value's rows avoids this, though the key stays in the URL.